**On-call runbook: a stuck agent that mixes async tools with server-side work**

*Scope.* An agent on the Claude Messages API with `claude-opus-5-6`. It uses async tools (a slow custom tool is answered with `status: "running"`, and a late result follows), server tools, the MCP connector, and programmatic tool calling, in which Claude's code calls the application's tools. A "pending block" is a `server_tool_use` or `mcp_tool_use` block with no result in its response.

**Step 1. Look at the message sent after the last `pause_turn`.** If that response had a pending block and a late result went out with it, expect no error in the logs, since the API accepts the request. Claude might have read the result as text from the other tool's output, told the user, and waited. Fix the loop so that late results stay queued until a response arrives that isn't paused.

**Step 2. Search `messages` for truncated responses.** A response with a pending block and `stop_reason` `max_tokens` doesn't belong in the history. Neither does one with any other value besides `pause_turn` and `tool_use`. The loop must leave such a response out when it builds the next request.

**Step 3. Time the answers to calls from Claude's code.** The code waits about 4 minutes for a final result. Compare that figure with the tool's run time. A longer job needs a final result within the window that says the work continues, with the output coming from a later tool call.

**Step 4. Check the slow tool's definition.** Only a direct call from Claude can be async. If Claude's code is reaching the slow tool, set `allowed_callers` to `["direct"]` or delete the field. Either edit makes Claude call the tool directly.